Marketing reviews that stretched for days, hours of manual comparison in contract redlining, privacy impact assessments whose formats had to be recreated from scratch, and even the triage of physical mail all appeared on one whiteboard. The list came from a conference room session about pain points, and that session was the starting step for Anthropic's legal team when it set out to build workflows with Claude, as Anthropic reported in December 2025.